# Five mistaken beliefs about message threads

Message threads are a beta feature of the Claude Messages API in which the server holds a conversation for a while, letting later requests carry only new messages. These five assumptions lead to bugs or wrong estimates.

**"The server has the transcript, so I can skip saving it."** Your application is the record. Store each message, Claude's answers too, and write the code that resends the full conversation before you ship. Nothing in a response confirms that the API kept the turn.

**"A thread lasts as long as the user's chat."** Storage is best-effort and brief. Five minutes after the last request, the thread expires, and each response that the API stores resets that clock. Deletion follows no more than 1 hour after the last use.

**"I can fetch a thread later, or delete it when I'm done."** There are no endpoints for listing, reading or deleting message threads. The thread endpoints a developer may remember belong to session threads in Managed Agents, a separate feature. Message threads are found on the Messages API and nowhere else.

**"Sending fewer bytes means paying less, and caching comes with it."** A thread alters neither pricing nor rate limits. It performs no prompt caching for you either. You place cache breakpoints yourself, as you would with no thread, and should expect some caching limits to differ inside one.

**"The beta header is needed only to open the thread."** The value `message-threads-2026-08-12` has to accompany every request in the thread, the first and all that follow:

```
anthropic-beta: message-threads-2026-08-12
```